An HR analyst in Brooklyn reads that the city regulates some tools used in hiring decisions and asks a colleague whether that rule is active and what it requires. The colleague opens the AI Governance Currency Watch, a reference file in Anthropic's AI Governance plugin in the anthropics/claude-for-legal repository.

According to the file, New York City's Local Law 144 was in force as of May 2026. It requires an annual bias audit for AEDT, the file's abbreviation for the tools the law covers, when used in hiring or promotion. Since the file tells readers to verify any obligation against a current source before relying on it, the colleague sends the analyst to the NYC DCWP, the source the file names for this law.